Skipping federation issuers, federation rules and the token exchange is correct for one group of developers who combine Claude with Google Cloud. Their authentication runs on Google Cloud credentials, so the Workload Identity Federation setup that trades a Google identity token for a Claude API access token has no role for them. These are the developers who use Claude Models on Google Cloud (Anthropic managed).